**The `rubric` field of `user.define_outcome`**

`rubric` tells the grader how to assess an outcome defined by a `user.define_outcome` event in a deployment's `initial_events` (`POST /v1/deployments`, Claude API beta Managed Agents). It takes one of two shapes. With `type: "file"`, it gives the `file_id` of a rubric uploaded through the Files API. With `type: "text"`, it gives inline `content` of at most 262144 characters, written as plain text or markdown, which the grader treats as freeform text.

```json
"rubric": {"type": "file", "file_id": "FILE_ID"}
```